At launch, the text editor tool carried the version `text_editor_20241022`. Anthropic released it on October 22, 2024 with Claude Sonnet 3.5, a model that has since been retired. It gave Claude the ability to view, create and edit files through five commands: `view`, `create`, `str_replace`, `insert` and `undo_edit`. Of these, `undo_edit` was later removed in `text_editor_20250429`, the April 29, 2025 release for Claude 4.